The fast mode setting interacts with prompt caching on the Claude API: changing `speed` in the middle of a conversation misses the prompt cache. Fast mode is enabled on Claude Fable 5.2 or Claude Opus 5.5 with this setting:

```
speed: "fast"
```

It gives up to 2.5x higher output tokens per second at twice the standard token prices. Choosing the speed at the start of a conversation and keeping it avoids this cache miss.